The Daloopa connector is one of the financial data provider connectors in Claude for Financial Services. It supplies high-quality fundamentals and KPIs (key performance indicators) from SEC filings. Like the product's other provider connectors, it uses the Model Context Protocol (MCP), so users query the data in natural language and get responses with source citations. Using it takes both Claude for Financial Services and a valid license for Daloopa.